A data architect at a shipping firm gets a question from the operations director: can an AI agent answer questions about the company's freight data without the team building its own connection? The firm already uses Dremio over its lakehouse.

Dremio provides a Model Context Protocol (MCP) server for this purpose, and it appears in the Claude marketplace as Dremio Cloud. According to Dremio's listing, the server allows AI agents to do three things securely with enterprise lakehouse data: access it, query it and reason over it. The route to the data is Dremio's unified semantic layer, and the listing says agents respect the shared business definitions that users work with in Dremio. The architect can tell the director that Dremio offers the connection and can point to the "Add to Claude" option on the Dremio Cloud listing.